**spiffe-helper deployment by platform**

spiffe-helper fetches a JWT-SVID (a SPIFFE workload's signed JWT) from the SPIRE Agent, writes it to a file and keeps it refreshed. For Workload Identity Federation with the Claude API, the way it runs follows the platform:

- Kubernetes: a sidecar container, sharing a memory-backed volume with the application container.
- Virtual machines and bare metal: a system service alongside the workload, with the helper and the workload both pointed at a shared directory.

In both layouts the token passes from helper to workload as a file in a location they have in common.